Suppose a shell defines two different proxy addresses, one in `HTTPS_PROXY` and another in its lowercase twin. Claude Code picks the lowercase value, because it checks proxy variables in a fixed sequence and takes the earliest one that has been set. Uppercase and lowercase names are both valid. The HTTP variables only come into play when neither HTTPS variable is set. The full sequence is `https_proxy`, then `HTTPS_PROXY`, then `http_proxy`, and finally `HTTP_PROXY`.